Across a dozen side projects on her laptop, Priya keeps correcting Claude Code in the same two ways. She tells it that she uses pnpm rather than npm, and she asks it to suggest tests. These are her own tastes, so she does not want to copy them into each repository.

The right place is `~/.claude/CLAUDE.md`. A `CLAUDE.md` is a plain markdown file of instructions that Claude Code reads automatically, and the one at this path applies to every project on her machine, which makes it suited to personal preferences. Priya writes:

```markdown
- I use pnpm, not npm.
- Always suggest tests.
```

Claude Code merges this file with any more specific `CLAUDE.md` that it finds, such as the one at a repository's root, so each project can still describe its own architecture, conventions and commands.